**Exercise: put the steps in order for a live Helm MCP tunnel**

A Claude Enterprise MCP tunnel stack named `mcp-tunnel` is running on Helm, has a stored setup token that nobody has revoked, and has no failed setup. The network's HTTP forward proxy is configured. Arrange these actions.

- A. Tell the network team that it can close the direct route to Anthropic.
- B. Run the tunnel client's `doctor` command on every gateway pod.
- C. Apply the change.
- D. Delete the token's Secret.
- E. Have an Owner revoke the token, then compare CA fingerprints.
- F. Wait for the rollout to end and old pods to disappear.

**Answer: C, D, E, F, B, A.**

**C** leads because the earlier cases (rerunning a failed setup, resuming add-a-cluster or add-a-host steps, following a new install's setup) don't match, which leaves the running stack case.

**D** comes before **E**. It uses `kubectl -n mcp-tunnel delete secret tunnel-setup`, and `certificates.setupTokenSecret` stays set, since later upgrades and syncs succeed without the Secret. The deletion revokes nothing, so E is still required.

**F** gates **B**:

```bash
kubectl -n mcp-tunnel get pods -l app.kubernetes.io/component=gateway
kubectl -n mcp-tunnel exec <pod> -c tunnel-client -- \
  /tunnel-client doctor --config /etc/tunnel-client/config/tunnel-client-config.yaml
```

The second command runs once per listed pod. A differently named install substitutes its name for `mcp-tunnel`.

**A** is last. A client lacking the proxy's address talks to Anthropic directly and disconnects when the network team or the egress policy closes that route. The Verify connection checks can't stand in for B, because such a client passes them, whereas `doctor` shows how it connects.